`/reload-plugins --force` applies a Claude Code plugin reload even though it invalidates the prompt cache. It is needed when the reload would add or remove a plugin MCP server or the `LSP` tool. For MCP servers, the plain reload prints this line:

```text
This reload changes MCP tools (...) — your next message will re-read the whole conversation instead of using the cache. Run /reload-plugins --force to apply.
```

In the LSP case the line begins `This reload adds the LSP tool` or `This reload removes the LSP tool`. Starting a new session is the alternative to forcing the reload.